**Accept edits mode in Claude Code**

Accept edits is a Claude Code permission mode in which Claude edits files without asking first. The mode covers more than edits: common filesystem commands like `mkdir`, `mv` and `rm` run without asking too. Any other command still requires the user's approval before Claude Code runs it. This separates Accept edits from Manual mode, which asks before both file edits and shell commands.